Marking which conversation a traced Claude API request belongs to can be done call by call in the Anthropic Go SDK. The conversation ID, a string such as `"conv_42"`, travels as a request option: an extra argument that follows the params and covers only that one call. For OpenTelemetry tracing, the option that carries the ID is `option.WithOpenTelemetryConversationID`:

```go
message, err := client.Messages.New(ctx, params, option.WithOpenTelemetryConversationID("conv_42"))
```